A mentor at a startup accelerator plans to sit beside a founder during a guided agent build. She wants to know the stages ahead of time so she can tell how far along they are.

The main skill in anthropics/launch-your-agent, a Claude Code skill for building on Claude Managed Agents, lives in `.claude/skills/launch-your-agent/` and has 4 phases, in this order:

1. interview
2. stage & launch
3. grade & iterate
4. run without you

Launching comes second and grading third, so a founder whose agent has just launched still has two phases ahead. The same directory includes references: interview mapping, verified API call shapes, an examples bank and an overview template. The mentor can read those in a clone of the repository before the session.